Before spending an afternoon on retry code, the developer of a codebase Q&A bot wants a rough number. The bot caches a large repository snapshot, and refused questions get resent to another Claude model. How much would skipping the second cache write save?

Fallback credit, a beta Claude API feature enabled with `fallback-credit-2026-07-01` on both requests, lets the retry send a token from the refusal. Tokens that the first model read from its cache are then billed at the read price instead of the write price.

Here is one worked case. Assume 100,000 cached tokens and a fallback model whose input costs $5 USD per million tokens. Caching them again comes to $0.625 USD with no token and $0.05 USD with the token. Treat these figures as an illustration only, since cache read pricing varies from model to model. Recalculate for the fallback model you use.